**What return type should my PHP message factory declare?**

*It returns whatever `with()` builds. It has said `: MessageParam` forever, and today it blows up.*

Declare the union of the three role classes: `UserMessageParam|AssistantMessageParam|SystemMessageParam`. In the Claude PHP SDK for API version `2026-10-21`, no object is a `MessageParam`, so PHP throws a `TypeError` wherever a return type or a parameter type names it. Functions that receive your factory's result need the same edit:

```php
// Before
function send(MessageParam $message): void {}

// After
function send(UserMessageParam|AssistantMessageParam|SystemMessageParam $message): void {}
```

The classes are in the `Anthropic\Messages` namespace.